**How do I switch orgs in the Claude Console? I have two AWS accounts, each with Claude Platform on AWS.**

There is no switcher to find. For Claude Platform on AWS (the Anthropic-operated Claude API accessed through your AWS account), the Claude Console does not support organization switching. To reach the other organization, sign out of the Claude Console, then authenticate again through the AWS Console with the IAM role for the AWS account that the other organization belongs to. Claude Console access is federated through AWS IAM, so every change of organization means a fresh sign-in from the AWS side.